A cemetery's records office has Claude type plot details into a decades-old desktop database. After the developer upgrades to Claude Opus 5.6 on Amazon Bedrock, requests that declare `computer_20251124` are rejected.

The feature is computer use, a client-implemented tool, and the problem is the tool version. Claude Opus 5.6 and Claude Sonnet 5.6 reject the earlier computer use tools, and Amazon Bedrock is no exception. The developer replaces the old version with the toolset:

```
computer_toolset_20260801
```

The toolset is generally available (GA) and takes no beta header. That differs from `computer_20251124` and the versions before it, which are in beta on all five platforms: the Claude API, Claude Platform on AWS, Amazon Bedrock, Google Cloud Vertex AI and Microsoft Foundry. Moving to Claude Sonnet 5.6 instead would not avoid the change, since it needs the toolset as well.